**Claude API features that can change or disappear**

Some Claude API capabilities can change in breaking ways after notice is given, or be deprecated or taken away altogether. The same capabilities might be missing in certain regions, and might carry their own pricing or rate limits. These conditions apply to experimental features that haven't yet entered the standard API, which are called beta features and are requested through the `anthropic-beta` header.